**@-mentioning a subagent in Claude Code**

An @-mention tells Claude to run a particular Claude Code subagent for one task. Type `@` and choose the subagent from the typeahead, the same way you @-mention a file:

```text
@"code-reviewer (agent)" look at the auth changes
```

The mention doesn't forward your text straight to the subagent. Your full message still goes to Claude, and Claude writes the subagent's task prompt based on what you asked.